**Field mapping: Security posture response to attestation activity**

Three fields in the Compliance API's Security posture endpoint response have counterparts in an Activity Feed attestation activity:

- `organization_id` holds the same value as the activity's `organization_uuid`. The activity's own `organization_id` has the `org_` prefix.
- `controls[].id` equals the activity's `control`, except that `mdm_cowork_required_organization` counts as `mdm_chat_required_organization`.
- `attestation.attested_at`, where the response shows the attestation, equals the `created_at` of the newest `attested`, `changed`, or `renewed` activity. Compare these as times, not strings.